**Top-level shape of a List Plugin Marketplaces response**

List Plugin Marketplaces, an endpoint of the Plugins API that is limited to Claude Enterprise organizations, answers a successful request with status 200 and a JSON object that has two top-level fields. `data` is an array of plugin marketplace objects. `next_page` is either a pagination token, given as a string, or null. With the array's contents removed, the outline is:

```json
{
  "data": [],
  "next_page": "page_MjAyNi0wOS0xNlQxNDowNTowOVo"
}
```